**Which compliance setting tells me if employees can search all our connected company sources? And why can't I see whether we're centrally managed?**

Both come from the Compliance API's Get effective organization settings endpoint, GET `/v1/compliance/organizations/{organization_id}/settings`. The boolean `ask_your_org_enabled` reports whether members can search across the organization's connected sources. In organization settings its label is "Ask your org", or a name your organization chose for it, so match on the identifier.

Your second answer is the boolean `centralized_management_enabled`, which reports whether the parent organization is enrolled in Centralized Management. It describes the whole parent organization and is returned only to API keys that are not restricted to a single organization. A key limited to one organization won't receive it.